"Check the limits" is step 1 of applying for Enterprise Frontier Safeguards (EFS, in beta), because Anthropic's Verification Portal can accept an application from an organization unable to use what it requests. Two limits stand out. EFS is restricted to internal use unless Anthropic approves the company to offer EFS to its customers. An organization that has HIPAA readiness turned on can't get EFS.